The `issuer_url` field of a Claude API `FederationIssuer` object has to match the JWT `iss` claim exactly. A federation issuer is an external OIDC identity provider that an organization has registered and trusts for the RFC 7523 jwt-bearer grant. For an issuer whose `issuer_url` is `https://token.actions.githubusercontent.com`, the JWT's `iss` claim needs to be that identical string.